Keycloak doesn't check `typ` on the workload authorization grants that a self-hosted Claude Managed Agents deployment signs, so the realm requires a `platform` claim, which only grants carry. To verify this requirement, make the realm demand a claim absent from grants, for example `platform_test`, and confirm that a tool call leaves an `answer` of `invalid_request` in the deployment log of its session. The claim name is swapped in the `jwt-claim-enforcer` executor.